"List the CAs in use" is the step of a Claude Enterprise MCP tunnel leak check in which the engineer prints the certificate authority (CA) fingerprint of each install of the tunnel. Stopped installs are included, and so are installs that share a cluster or host. On Helm, each is queried with its own name and cluster context. On Docker Compose, each uses its own deployment directory. An added host uses the CA of its first host.